Your library in Claude is opened from the sidebar, where its row sits between Projects and Scheduled. Opening that row is how a user gets started with the feature, which keeps chats and artifacts together on Free, Pro, Max, and Ultra plans on the web and Claude Desktop. When the Artifacts row became Your library, as announced on December 14, 2026, existing chats and artifacts were all kept.